**Q: Edited `allowedProviders`, and now no Cowork task will start. Related?**

Check whether `anthropic` is still in the list. `allowedProviders` is a Claude Code managed setting, and Cowork in Claude Desktop is subject to it because Cowork (local mode) runs Claude Code on the member's computer. When the list includes `anthropic`, Cowork tasks start as usual. When `anthropic` is missing, no Cowork task starts at all.

Fix it where Cowork tasks read it: the `managed-settings.json` file on the computer, or the Claude Code policy from your device management tool. A change to server-managed settings on claude.ai won't help, since Cowork tasks never receive those. The key stops applying to Cowork only if the Claude Desktop policy sets `requireCoworkFullVmSandbox` to `true`.